**When the refresh works but the secret store write fails**

Fresh customer tokens can arrive from `auth.claude.com` while the secret store refuses to accept them. In that case, Anthropic's Python sample for Claude Platform Linked billing, a Claude Platform OAuth beta feature, retries the write alone and doesn't refresh again. It tries as many as 5 times, with pauses of `2**attempt` seconds in between, and catches `OSError` as a placeholder for whatever the store raises. After the last failure, `refresh_connection()` raises `RefreshOnHoldError`, and the unsaved tokens are available on the exception's `new_tokens` attribute.

```python
try:
    refresh_connection(connection_id)
except RefreshOnHoldError as error:
    if error.new_tokens is None:
        raise
    save_tokens(connection_id, error.new_tokens)  # store them; don't refresh again
```